The Quality Control Checklist for Initiation Reports, part of the initiating-coverage skill in Anthropic's anthropics/financial-services repository, specifies row counts for the financial statement tables in the DOCX report. The full income statement has 40-50 rows and shows 5 years historical plus 5 years projected. The full cash flow statement has 30-40 rows and the full balance sheet 35-45 rows. Revenue is tabulated three ways: by product (20-30 rows), by geography (15-20 rows) and by channel (10-15 rows).